`linkedin-pages` is the skill in the Windsor.ai for Local Business plugin that handles organic LinkedIn company pages through Windsor.ai. It covers follower growth and page views. For posts, it covers impressions, clicks, reactions, comments, shares and engagement rate. The skill also provides follower and visitor breakdowns by industry. The plugin itself is listed in the Claude marketplace.